A dashboard that displays webhook details on Claude Platform on AWS can read a webhook without receiving its signing secret. The secret is write-only, so the read route `GET /v1/webhooks/{id}` supplies webhook metadata only. The AWS IAM action that the dashboard's principal needs for this route is `GetWebhook` in the `aws-external-anthropic` namespace, and holding it reveals no signing secret.